**Reading fallback credit error messages as edit instructions**

Fallback credit is a Claude Platform beta (header `fallback-credit-2026-07-01`). After a model refuses a request, the retry to a fallback model can carry a token from the refusal to redeem a credit for cached input. Many rejections of that retry are repaired by one edit that keeps the token.

Check the prefix before editing anything. Token errors start with `fallback_credit_token:` and are 400 `invalid_request_error` responses, with stated exceptions such as the 529 `overloaded_error` for `redemption temporarily unavailable`. An unprefixed 400 means that the fallback model's own validation rejected the request.

| Message after the prefix | Edit that keeps the token |
|---|---|
| `{fields} must be omitted from the retry to redeem the token` | Delete the named fields, which the fallback model doesn't accept. |
| ``cannot be combined with `fallbacks` `` | Delete `fallbacks`. |
| ``is not valid for model `{model}` `` | Change to a fallback model that is permitted for this refusal. |
| `the appended-assistant retry form is not available for requests with output_format set; ...` | Delete the appended assistant message. |
| `the appended-assistant retry form is not available for requests with a forced tool_choice; ...` | Delete the appended assistant message. |

The appended assistant message is the refusal's partial response, added so that the fallback model continues it. The two "not available" errors follow from `output_config.format` and from a `tool_choice` of `any` or `tool`. A third error can share their fix: `request body ... does not match the original refused request` appears when the appended partial response doesn't match or isn't accepted, and the request is then resent with the token and without that message.

Removing the message isn't always enough. If server tools ran and the request also set an output format or forced a tool, neither form is accepted, and the token is discarded.